**Will the API notice that Claude never said this?**

*I'm importing an old chat transcript whose replies were typed by a person. Can those go in as `assistant` messages to the Claude Messages API, or must they be real model output?*

They can go in. Earlier `assistant` messages don't need to originate from Claude, and you are free to write them yourself:

```python
messages=[
    {"role": "user", "content": "Hello, Claude"},
    {"role": "assistant", "content": "Hello!"},
    {"role": "user", "content": "Can you describe LLMs to me?"},
]
```

Watch the final position, though. An `assistant` message placed last in `messages` is a prefill, text that Claude continues, and it follows separate rules. Claude 4.5 and earlier models accept a prefill unless they are retired on your platform, while all other models return a 400 error. An `assistant` message anywhere else isn't a prefill.